**We want to spread the subagents from Claude's orchestration mode example over several machines. Is its JSON journal going to hold up?**

Plan to replace it. The Python example for the Claude API, which runs `claude-opus-5-6` subagents in parallel, keeps its journal in a local JSON file, and each subagent run goes through that journaling step. A harness meant for real workloads typically uses durable journaling, with a store that meets two requirements. It has to survive process restarts, and it has to stay safe when writers on multiple machines write concurrently. The journaling pattern itself carries over unchanged; the storage underneath it is what you swap out.